**Q: With the `file_upload` browser tool in the Claude beta Messages API, I can just point at the upload control with x/y coordinates like I do for clicks, yes?**

No, coordinates aren't accepted here. The input, `BetaBrowserFileUploadInput`, sets the value of a file-input element to one or more files, and its `target` must be an element reference: a `BetaBrowserRefTarget`, whose `ref` comes from a prior `read_page` or `find` result. At least one of `paths` or `document_ids` is also required to identify the files. The `tab_id` field is optional and defaults to the active tab when omitted.

```json
{
  "target": { "type": "ref", "ref": "ref_7" },
  "paths": ["<file path>"]
}
```